A reverted fix can come back: PR Steward, the Claude agent that pushes commits to GitHub pull requests, is able to make the same change again. For that reason, hold it back before reverting anything, either by removing the `claude-pr-steward-watching` label or with a `@claude stop` comment. Once it has stopped, revert the unwanted commits, which are the ones by `Claude <noreply@anthropic.com>`.